Narrowing what a former team lead can reach across Claude Platform workspaces sometimes has to begin outside the workspace. If the lead appears as Workspace Admin everywhere, and attempts to lower that role or take them out of a single workspace are not allowed, the access is coming from their organization-level role. Workspace-level edits stay unavailable until that higher role is changed, so it must be changed first. The role that grants Workspace Admin in all workspaces automatically, and fixes it in place, is organization admin.